**Q: Coming from `json.loads`, I treat "it parsed" as "it's well-formed." Does that carry over to streamed Claude tool arguments in Python?**

It does not. With `"eager_input_streaming": True` on a tool, the server skips input validation, and the Anthropic Python SDK uses a tolerant parser. It raises `ValueError` only for JSON that it cannot parse at all. Other malformed JSON can come back silently as a truncated or mistyped object, for example when a string contains an unescaped inner quote. For a `write_file` tool with string fields `path` and `contents`, check the parsed input before the call:

```python
args = block.input
valid = (isinstance(args, dict)
         and isinstance(args.get("path"), str)
         and isinstance(args.get("contents"), str))
```

`block` is a `tool_use` block from `stream.get_final_message()`. Do not call the tool when `valid` is false. This guard covers types only, so the path still needs its own confinement check.